**Same request, two organizations, one fails**

*Odd one. An identical Claude API call with a `claude-haiku-4-5` executor and a `claude-opus-5-6` advisor succeeds in one organization and returns a 400 in another. I thought a 400 on the advisor tool always meant mismatched models.*

A mismatch is only one cause. The advisor tool (beta) also returns `400 invalid_request_error` when the advisor model requires data retention, as Claude Opus 5.6 does, and the organization doesn't meet that requirement. An invalid pairing of executor (top-level `model`) and advisor (tool `model`) gives the same error, but your pairing is valid, so the retention requirement is the likely cause.

In the organization that doesn't meet it, change the tool's `model` to Claude Opus 5.5, which is also a valid advisor for `claude-haiku-4-5`:

```json
{"type": "advisor_20260301", "name": "advisor", "model": "claude-opus-5-5"}
```